**All I wanted was to rename our old GitLab federation rule, and the Claude API won't take the change. I didn't touch the match at all, so why does it care?**

For rules on well-known shared issuers (GitHub Actions, GitLab, Buildkite, Terraform Cloud, Google), the Update Federation Rule endpoint re-checks the tenant-identity requirement on every update, whatever field you edit. If your rule's stored `match` doesn't yet constrain tenant identity, even a rename or a new description must arrive together with a conforming `match` in the same request.

A conforming `match` uses an identity-bearing claim, a tenant-pinning subject prefix (the kind written `repo:YOUR_ORG/...`), or a CEL condition referencing one of those identity claims. Because `match` is replaced as a whole object, include any existing matcher fields you still want.